**Silencing a known risk without losing track of it**

Gareth triages security reports for a university's IT group. With a previous tool, he closed the same harmless warning after every run and kept a text file explaining why.

Claude Security (beta, Enterprise plans) replaces that routine with dismissal. A finding can be dismissed as a false positive, an accepted risk, a duplicate, or for another reason, and Gareth can add a triage note holding the explanation he used to keep in the file. A dismissed finding stays closed. When a later scan reports the same issue, Claude matches it to the dismissed finding and keeps it closed, so it doesn't return to his queue. The decision is reversible: if the department stops accepting the risk, Gareth can reopen the dismissed finding himself at any time.